# A conversation about launching on a newly attached EFS bucket

Two engineers discuss a workspace that was just switched to customer-owned storage, the Enterprise Frontier Safeguards (EFS, beta) option that keeps Sealed Safety Data in a bucket in their own cloud account.

**Mei:** The Claude Console says **Active**. Can I point production at the workspace?

**Tomas:** Not on that basis. The **Active** status can show up before objects arrive. Send test requests with nothing sensitive in them, and look for new objects under `slab/`.

**Mei:** Suppose I see some. Then we go?

**Tomas:** Then we wait another 10 minutes. Anthropic's servers pick up the change at different moments, and until that wait is over the workspace's Sealed Safety Data might land in Anthropic-managed storage. Test requests are all we send in the meantime.

**Mei:** Is that true of every workspace?

**Tomas:** Claude Platform has one exception. When an existing workspace on Legacy Zero Data Retention, or ZDR, gets its first bucket, Anthropic retains no more of its data than on Legacy ZDR until the change takes effect. Ours was never on Legacy ZDR.

**Mei:** I just listed the folder, and new objects are appearing already. I haven't sent any tests yet.

**Tomas:** Is another workspace using this bucket?

**Mei:** The support workspace has been writing to it for a while.

**Tomas:** Then new objects don't show that our change took effect. With a bucket that already receives data from another workspace, we ask our Anthropic account team before sending real traffic to the new one.